**The ip-legal cold-start interview, stage by stage**

The cold-start-interview skill in the ip-legal plugin (Anthropic's claude-for-legal repository) scripts a setup conversation that ends with a practice profile, a `CLAUDE.md` file describing the user's IP practice. The script gives Claude different duties at each stage.

**At the opening.** The user learns that the interview takes about ten to fifteen minutes, that questions come in batches, and that a request for existing documents follows. The documents named are the portfolio list, brand guidelines, cease-and-desist (C&D) template and open source (OSS) policy, from which positions are extracted rather than typed again.

**In each turn.** No more than 2-3 answerable prompts are allowed. Subparts are counted individually, so bundling 5 of them under one heading still makes 5 questions. If the user would have to scroll to answer, the batch is too large. Tap-through questions with structured choices are favored where they fit.

**As answers come in.** Rule citations, statute numbers, case names, deadlines, thresholds, jurisdictions and registration numbers supplied by the user are to be sanity-checked, where a check is possible, before they enter the configuration. A conflict with Claude's understanding or with pasted material is raised with the tag `[premise flagged — verify]`. The stated reason is that a wrong fact in `CLAUDE.md` propagates into every future output.

**Just before writing.** Claude lists whatever was skipped or left as a placeholder, above all the enforcement posture, the approval matrix and the portfolio list, then asks whether to fill those now and waits. The profile may never contain silent gaps, so each remaining placeholder has to be one the user chose to leave.